**A user approved only `openid email` when signing in with Claude, plus offline access. Can I slip `profile` into the next refresh to get their name?**

No. In signing in with Claude (a Beta Service), the `scope` on a refresh may contain only scopes that the person approved, so it can be narrower than the approval but shouldn't add to it. Sending just `openid` is fine, for example. To get everything back, leave `scope` out of the refresh: you then receive every approved scope that's still turned on for your app, and this works after a narrower refresh too. To see what you actually hold, read the `scope` field of the token response, which lists the granted scopes.